One turn of a conversation reaches your AI security server and the next one doesn't: in Inference hooks for Claude Enterprise, that pattern can come from a partial rollout. Sampling happens once per request and holds for that entire conversation turn. Unsampled requests and files continue uninspected, even under the **Block the request** failure handling choice. The sample size comes from **Requests inspected (%)** in the **Rollout** settings, where 100 means everything is inspected and 0 means nothing is.